Your operating system narrows down how to install the latest Claude Platform command-line tool, the one a person uses to get an `org:admin` token for managing a Claude Console organization. One curl command covers three environments: macOS, Linux and WSL (Windows Subsystem for Linux). Homebrew is a second option, listed for macOS. Whichever you pick, the tool you end up with is the `ant` CLI.

```bash
# macOS, Linux or WSL
curl -fsSL https://platform.claude.com/install/ant.sh | sh

# macOS with Homebrew
brew install anthropics/tap/ant
```